Samir, a backend developer, has an internal service that checks whom each Google ID token was issued for. The value it expects is not the service's web address, and he needs Claude Code sessions to reach it through the self-hosted Agent Proxy.

The proxy adds ID tokens through a secrets file entry with `identity: gcp_id_token`. The value that Samir's service checks is the token's audience. When no audiences are listed, the audience must be the host's own URL, which doesn't suit his service.

The entry's `audiences` field handles this case. For each allowed host, it can name the only audiences that a token for that host may be for. Samir lists his service's expected audience for its host, restarts the proxy, and enters the same value in **Audience** when he saves the **GCP workload identity IAP** credential on claude.ai.